# Troubleshooting: a `claude -p` run ignores my settings

**Symptom.** A Claude Code run started with `claude -p` behaves as though a hook or permission rule did not exist, and no dialog appeared.

**Cause.** Runs with `-p` never show a dialog about broken settings. Claude Code skips a broken user, project or local file, or just its broken values, and proceeds with what remains. That does not apply when a managed settings document can't be parsed.

**Diagnosis.** Under the default `text` output format, stderr reports the damage:

```text
These settings did not load, so nothing in them is in effect, including hooks, permission rules and sandbox settings, though environment variables they already set can stay:
  /home/you/.claude/settings.json (cleanupPeriodDays): Expected number, but received string
These settings entries were skipped; the rest of each source is in effect:
  /home/you/app/.claude/settings.json (permissions.allow): Invalid permission rule "Bash(ls) x" was skipped: Malformed Tool(content) rule. Rules take the form Tool or Tool(content) and must end at the closing ")"; parentheses inside the content are literal
Fix each problem listed, then start Claude Code again. For settings sent with applyFlagSettings, shown as SDK inline settings, send them again instead.
```

The first group is whole files. One string in `cleanupPeriodDays` took out the user file along with its hooks, permission rules and sandbox settings, although environment variables it had already set may remain. The second group is single entries: `Bash(ls) x` continues past its closing parenthesis, so that rule alone was dropped. Running `claude doctor` in your terminal afterwards also shows what was rejected.

**Fix.** Give `cleanupPeriodDays` a number, rewrite the rule as `Tool` or `Tool(content)`, such as `Bash(ls)`, and start Claude Code again. Settings sent through `applyFlagSettings`, labeled SDK inline settings, need to be sent again instead.